**I administer a third-party Claude Desktop deployment. People keep switching models and cranking up effort, and it sticks as their default. What controls do I have?**

Claude Desktop v2.110.0 (2026-09-15) added three for third-party (3P) deployments:

- `defaultModelEffort` sets the effort level at which the default model starts.
- `maxEffort`, placed on an entry in `inferenceModels` (your configured model list), hides that model's higher effort levels and holds Code sessions to the cap.
- `alwaysStartWithDefaultModel` starts every new conversation or task on the default model and stops saving a person's model and effort changes as their default.

For the sticking you describe, use `alwaysStartWithDefaultModel`. To limit how high effort can go on a particular model, set `maxEffort` on that model's entry.